**Two meanings of "search" on Claude Platform**

Suppose a product has an internal knowledge index and also a large catalog of tools. To have Claude cite passages retrieved from the index just as it would cite web search results, the product sends them with a source and title in content blocks called search results. To keep Claude from loading every tool definition, the product lets it look through the catalog and pull in only the ones required, which is the purpose of the tool search tool.